With AWS credentials, a region and a workspace ID in environment variables, Managed Agents (beta) deployments can be listed through a SigV4-signed curl call. The signing string is `aws:amz:$AWS_REGION:aws-external-anthropic`, the session token goes in `x-amz-security-token`, and the workspace goes in `anthropic-workspace-id`. Version `2026-10-21` and beta `managed-agents-2026-04-01` are sent too. This is the List Deployments request for Claude Platform on AWS.

```bash
curl https://aws-external-anthropic.$AWS_REGION.api.aws/v1/deployments \
    --aws-sigv4 "aws:amz:$AWS_REGION:aws-external-anthropic" \
    --user "$AWS_ACCESS_KEY_ID:$AWS_SECRET_ACCESS_KEY" \
    -H "x-amz-security-token: $AWS_SESSION_TOKEN" \
    -H "anthropic-workspace-id: $ANTHROPIC_AWS_WORKSPACE_ID" \
    -H 'anthropic-version: 2026-10-21' \
    -H 'anthropic-beta: managed-agents-2026-04-01'
```